# Post-Incident Review: Follow-Up Actions After Replacing an MCP Tunnel

**Summary.** In this illustrative review, a team running an MCP tunnel on Claude Platform (research preview) suspected that its proxy host had been compromised. The stack was stopped and the old tunnel was archived.

**Recovery as performed.** The team reported the suspected compromise to Anthropic support. It provisioned a fresh tunnel and rotated the OAuth tokens that the affected MCP servers had issued. The replacement stayed offline until engineers had inspected three sets of logs for the suspect window: proxy, cloudflared and MCP server. This matched the recommended order.

**Gaps found against the recommended practices.**

1. *Nobody was alerted.* An engineer noticed odd traffic by chance. Action: alert on warnings, errors and unusual traffic patterns coming from the tunnel stack.
2. *Credentials had no rotation calendar.* Action: rotate the server certificate and the tunnel token on a regular schedule, and rotate them immediately whenever compromise is suspected.
3. *Images were neither pinned nor current.* Action: follow new proxy releases, and pin each image by its SHA-256 digest.
4. *Secrets were handled informally.* Action: bring the private keys and tunnel tokens under the organization's secrets-management practices so that they are protected at rest.
5. *SSO was off.* Tunnels, federation rules and service accounts are all managed in the Claude Console. Action: enable SSO for the organization, which enforces the identity provider's session controls on the admins able to change those objects.

**Ownership.** The platform engineers who run the stack take items 1 through 4. Item 5 goes to the team that administers the identity provider, together with the Console admins.